At least one and at most 1000 text items fit in a single event that adds system context to a Claude Managed Agents session. An empty list falls outside that range, and so does a list of 1001. The limit belongs to the `content` field of the `system.message` event, where every entry takes this shape, shown as a Python dictionary:

```python
{"type": "text", "text": "..."}
```